**Q: My new config for our Claude app looked quicker than the old one in a single eval pass. How do I know the gain is real and not jitter?**

A single pass isn't enough. In an eval hill-climb aimed at latency, a difference has to clear four noise rules before it counts:

- Interleave the configurations you're comparing, alternating between them during measurement.
- Run three full passes for the configuration you plan to keep, and three for the baseline you compare it with.
- Hold the measuring client and the path fixed throughout.
- Say "can't tell" when the measurements don't separate the two.

With one pass, you haven't met the three-pass rule yet. If the difference stays unclear after proper measurement, report it as "can't tell" and claim no improvement.